Someone on a Pro, Max, Ultra, Team or Enterprise plan who wants Claude to handle jobs across accounting, payments, CRM, email and similar business tools has the plan needed for the Small Business plugin. That person does not have to use the desktop app to get it, since Claude on the web also offers the plugin. Both the web version and the Claude desktop app let a user add it.